**Can I lock a Claude Tag AWS role to particular Slack channels instead of the whole org?**

Yes. The `StringLike` condition on your Subject prefix is the minimum and admits every agent in your organization, an agent being Claude's identity in one Slack channel. Where your use case allows, pin the role to specific agents, which is the strongest form: use `StringEquals` on `identity.anthropic.com/agents:sub` with one full subject or a JSON array of full subjects.

Copy a channel's subject from its **Advanced** tab. If none is shown, learn it from CloudTrail after a first sign-in under the prefix condition. Before adding a subject, check that it starts with your Subject prefix, `wimse://identity.anthropic.com/org/<your organization ID>/agent/`. Public channels shared inside an Enterprise Grid are an exception, since other sessions can use their agent ID.